**Q: Amazon Marketing Cloud support in Amazon Ads Optimizer – Automations.app? What does it produce?**

Measurement briefs. The relevant skill is `amazon-ads-amc-measurement`, which the plugin's Claude marketplace listing says designs privacy-safe measurement briefs for Amazon Marketing Cloud (the "amc" in the skill's name).

The listing is also specific about what the skill draws on. It builds the briefs from authorized aggregate outputs and from known datasets. Amazon Ads Optimizer – Automations.app includes this skill as one of its 12 Amazon Ads skills, alongside others that deal with budgets, display campaigns, ACoS, ROAS and attribution.